Searching, analyzing and pulling case insights from one's documents in seconds is what one Claude marketplace listing says a connection to Claude makes possible. The stated approach is to bring the listed product's AI and analytics together with workflows built on Claude. The product making that claim is Everlaw, whose marketplace entry on claude.com invites users to connect Everlaw to Claude.